**PostgreSQL questions and answers from the sql-queries skill**

The answers below reflect the PostgreSQL entry of the sql-queries skill, which ships in the Data Analyst plugin in anthropics/knowledge-work-plugins.

**Which JSON operator returns text?** `data->>'key'` returns text, while `data->'nested'->'key'` returns JSON. For text at a nested path, write `data#>>'{path,to,key}'`.

**What is shown for arrays?** The entry lists three operations:

```sql
ARRAY_AGG(column)
ANY(array_column)
array_column @> ARRAY['value']
```

**How are strings joined and split?** Both `first_name || ' ' || last_name` and `CONCAT(first_name, ' ', last_name)` concatenate. `SPLIT_PART(str, delimiter, position)` does the splitting.

**What number is Sunday?** `EXTRACT(DOW FROM created_at)` gives 0 for Sunday. The value does not carry over to BigQuery, where `EXTRACT(DAYOFWEEK FROM created_at)` gives 1 for Sunday. Snowflake's weekday function is `DAYOFWEEK(created_at)`, and Redshift's expression is `DATE_PART('dow', created_at)`.

**How should a slow query be examined?** The skill says to profile it with `EXPLAIN ANALYZE`.

**Where do indexes belong?** They belong on columns that are frequently filtered or joined. When the same filter condition recurs, the skill recommends a partial index for it.

**Is `IN` or `EXISTS` preferred?** For correlated subqueries, meaning subqueries that refer to the outer query, the skill favors `EXISTS` over `IN`.

**What helps with concurrent access?** The skill's tip for that situation is connection pooling.